Comparing a colleague's raw HTTP request with his own Python call, a developer on a campsite-review app suspects a typo. The raw request describes the reply's shape under `output_config.format`, while his code uses a shorter keyword.

Both names are right, because they belong to different layers of JSON outputs, a structured outputs feature. In the Python SDK, `client.messages.parse()` takes a Pydantic model through the argument `output_format`. The field that travels to the Claude API is `output_config.format`.

```python
class Review(BaseModel):
    campsite: str
    recommended: bool


response = client.messages.parse(
    model="claude-opus-5-6",
    max_tokens=1024,
    messages=[{"role": "user", "content": "Extract the review: Loved Pine Hollow, would return."}],
    output_format=Review,
)

print(response.parsed_output)
```

The SDK connects the two. It transforms the schema of `Review`, sends the result as `output_config.format`, validates what Claude returns, and places the parsed model in `parsed_output`. He passes the class and never has to write the API field himself.